A `sampling/createMessage` request, which a Model Context Protocol (MCP) server uses to ask the client for a model generation, describes the job in `params`. These can include `messages`, where each message has a `role` and `content`, along with `modelPreferences`, `temperature`, `systemPrompt` and `maxTokens`. Sampling is deprecated as of protocol version `2026-07-28`.

```json
{
  "method": "sampling/createMessage",
  "params": {
    "messages": [
      {
        "role": "user",
        "content": {
          "type": "text",
          "text": "What is the capital of France?"
        }
      }
    ],
    "modelPreferences": {
      "hints": [
        {
          "name": "claude-3-sonnet"
        }
      ],
      "costPriority": 0.3,
      "intelligencePriority": 0.8,
      "speedPriority": 0.5
    },
    "temperature": 0.1,
    "systemPrompt": "You are a helpful assistant.",
    "maxTokens": 100
  }
}
```